Asking questions, running scenarios and uncovering insights without context switching between tools is the stated purpose of the Carta integration listed on the Claude marketplace. It does this by giving an AI workflow direct access to investor data and to cap table data, the record of a company's equity ownership. On the handling of that information, the listing says of the user that "your Carta data remains secure and integrated."